### Escape sequences in a Claude Code status line

Escape sequences such as ANSI colors and OSC 8 links let a Claude Code status line script color its text or print clickable hyperlinks. The status line is the customizable bar at the bottom of Claude Code that shows whatever a configured shell script prints. Complex sequences can occasionally garble that display when they overlap with other updates to the interface. The risk also depends on layout: a multi-line status line that contains escape codes is more prone to rendering issues than a single line of plain text.